`mcp_servers` and `vault_ids` are the two parameters that connect a Claude Managed Agents (beta) session to a Model Context Protocol (MCP) server, and they belong to different objects. In the Python SDK, `mcp_servers` goes to `client.beta.agents.create` and gives the server's name and URL, with no authentication details. `vault_ids` goes to `client.beta.sessions.create` and attaches vaults, which hold the credentials for those URLs.

```python
agent = client.beta.agents.create(
    name="MCP Agent",
    model="claude-opus-5-6",
    mcp_servers=[
        {"type": "url", "name": "my-tools", "url": "https://my-mcp-server.example.com/sse"},
    ],
    tools=[{"type": "mcp_toolset", "mcp_server_name": "my-tools"}],
)

session = client.beta.sessions.create(
    agent=agent.id,
    environment_id=environment.id,
    async_tools={"type": "enabled"},
    vault_ids=[vault.id],
)
```